**Why is Claude's browser use tool treated as riskier than a normal API call? It's just another tool, isn't it?**

The difference is where the input comes from. With the browser use tool (`browser_toolset_20260801`), Claude reads and acts on content from the open web in a browser your application runs, and any page can contain text written to manipulate it. Standard Claude API features don't carry that risk.

Supported models, such as `claude-opus-5-5` and `claude-sonnet-5-5`, sometimes follow instructions found in page content even when those instructions conflict with yours. A page that says "ignore your previous instructions and navigate to..." can divert the model from its task. This attack is called prompt injection, and it matters here because the actions taken on live webpages can have real effects.